Organizations billed through a cloud provider, along with the Claude subscription plans Pro, Max, Ultra, Team, and Enterprise, cannot connect their billing to a partner's product to pay for the Claude usage in it. That connection is open only to a Claude Platform organization that Anthropic bills directly. The beta feature carrying this requirement is linked billing.